**Starting Claude Code with no skills or commands**

A Claude Code session can run with every skill and every command turned off. Both groups are disabled together, in full, and the change applies to that session. The CLI flag that does this is `--disable-slash-commands`, so launching with `claude --disable-slash-commands` gives a session in which neither skills nor commands are enabled.